An analyst at a property management firm sent Claude a group of maintenance reports to categorize. Now he has to write the code that collects the answers, and he needs to know where they come from and in what format. The Claude API's beta Message Batches API has a results endpoint for this. His submission is a Message Batch, a group of Message creation requests, and its results come from:

```
GET /v1/messages/batches/{message_batch_id}/results
```

The endpoint streams the results of the Message Batch as a `.jsonl` file, so his code should expect that format. The path is the batch's own path, with his batch ID in place of `{message_batch_id}`, followed by `/results`.